`docker compose logs --since 1h mcp-proxy` shows whether the proxy has picked up its new server certificate after you replace the certificate authority (CA) of a Claude Enterprise MCP tunnel on Docker Compose. Run it from the deployment directory, repeatedly:

```bash
docker compose logs --since 1h mcp-proxy
```

You are looking for `TLS certificate reloaded` with a time later than the setup run. Should 2 minutes pass without that line, create the proxy and tunnel client containers again instead. Installs with added hosts also need the new certificate copied to every one of them.